A genealogy site compiles long family histories with non-streaming calls from Go. The developer set `option.WithRequestTimeout()` to 25 minutes, yet the slowest requests still give up around the ten-minute mark.

A second limit is responsible. The default HTTP client in the Anthropic Go SDK waits at most 10 minutes for the response headers, and a request timeout does not lift that ceiling. Waiting longer requires supplying a client of your own, such as `&http.Client{}`, through `option.WithHTTPClient()`, in addition to the timeout:

```go
client := anthropic.NewClient(
	option.WithRequestTimeout(25*time.Minute),
	option.WithHTTPClient(&http.Client{}),
)
```

With both options set, the call to the Claude API can wait beyond 10 minutes for headers. An idle connection can still drop on some networks, so `client.Messages.NewStreaming()` remains the recommended approach for long responses.